Renzo, an IT contractor for a furniture wholesaler, is tidying up and wants to remove a stored credential that the company's Claude Tag setup no longer uses. His call to the beta Claude Tag API is turned away with HTTP 403 and the error code `claude_tag_credentials_not_enabled`.

That code means Bundle Credentials, the credentials belonging to a Claude Tag Bundle, are not enabled for the organization. The cause lies with the organization as a whole, and the details object, `BetaClaudeTagCredentialsNotEnabledErrorDetails`, carries nothing beyond the code:

```json
{"error_code": "claude_tag_credentials_not_enabled"}
```

Another route to his goal exists: an organization owner can delete the credential in claude.ai. Renzo is not an owner, so he asks the person who is to remove it there.